**Q: Zoom plugin, Phone skill: webhook migration dates are in the call handling reference, correct?**

No. In the Zoom Phone skill of the partner-built Zoom plugin (GitHub repository anthropics/knowledge-work-plugins), the API and webhook migration timeline is mapped to `references/deprecations-and-migrations.md`. The call handling file, `references/call-handling-patterns.md`, is where the call handling admin API goes.

Both assignments come from `references/source-map.md`, which pairs each topic with the skill documents that cover it. Three more topics are mapped there. App setup and OAuth point to `SKILL.md` and `environment-variables.md`. Smart Embed lifecycle and events are assigned two files, `examples/smart-embed-postmessage-bridge.md` and `references/smart-embed-event-contract.md`. CRM sample validation has its own document, `references/crm-sample-validation.md`.